**A broken grader is cheaper to find early**

When the runner and grader of a Claude app's eval are connected wrongly, discovering it after a full pass means paying for results that cannot be trusted. Most such bugs show up in a few minutes of checking beforehand. Known-good and known-empty inputs (oracle and null) test the scoring range, deliberately bad answers test any model judge, a forced API failure tests error handling, and the trial run's noise floor is set against the expected improvement. Together these four checks are the minimum pre-run audit.